**Troubleshooting: "I deleted my chats on a Claude Team or Enterprise plan. Is the data gone?"**

**Situation.** A member of an organization on a Claude Team or Enterprise plan deletes several chats. They no longer appear in the conversation history, and the member tells a colleague that Anthropic now has none of that data.

**What the deletion did.** On Team and Enterprise plans, users can delete their chats, and the effect is that those chats are removed from the visible history, which is the record of past conversations shown in the product. The disappearance of the chats is the expected result.

**Why the conclusion goes too far.** The visible history is not the only place where data is kept. Anthropic also retains data sent via Team and Enterprise plans in its backend systems, and it explains that retention separately. The member's statement is supported for what appears in the product, but the vanished chats do not show what the backend systems retain.

**What to do next.**

- To tidy the history shown in the product, deleting chats is the right action on either plan.
- To understand what Anthropic keeps behind the product, read its description of backend data retention.
- To control retention periods for the whole organization, check whether it is an Enterprise plan customer. Enterprise customers can set custom retention timelines for their organization's data.